Support agents at a travel company have each built their own homemade add-ons in Claude, and customers get different answers depending on who replies. The organization's Owner, Hana, wants everyone working from the company's shared set.

In a Claude Team or Enterprise organization, she goes to **Organization settings > Plugins & skills > Policy** and turns **User-created skills** off. Members then can neither upload nor create skills, and the plugin options no longer show in their **Add** menu. Some organizations list **Policy** as a separate page; there, the switch she needs is named **Members can create plugins**. Either one can be turned on again.

Hana's developers also use the Claude Code command line, where this job is done differently: the counterpart for restricting what users install there is Claude Code managed settings.